After a multi-agent run finishes, a team lead wants to see how Claude split up the job, but her Python program keeps only the final answer.

In a Claude Code dynamic workflow, the plan is a JavaScript file that the runtime saves under the session's directory in `~/.claude/projects/`. The Workflow tool result includes its path, so a Python Agent SDK program can capture it while streaming `query()` messages:

```python
SCRIPT_PATH_RE = re.compile(r"Script file: (.+?\.js)")

if isinstance(msg, UserMessage):
    blocks = msg.content if isinstance(msg.content, list) else []
    for block in blocks:
        if not isinstance(block, ToolResultBlock):
            continue
        text = block.content if isinstance(block.content, str) else str(block.content)
        if match := SCRIPT_PATH_RE.search(text):
            info["script_path"] = match.group(1)
```

Afterward, `Path(info["script_path"]).read_text()` returns the script. The regex scrapes plain text from the tool result, which is a demo convenience and not a stable API.